Who keeps the data, and for how long? If you decide both, the data is OpenTelemetry logging from Cowork or Claude Code, stored on infrastructure you run. If Anthropic holds it and no default period applies, it is a remote session from the Claude Enterprise Compliance API. If Anthropic holds it for 6 years, for a finite custom conversation retention period that the organization set instead, or for 30 days because HIPAA readiness is on, it is a Compliance API local session.